Suppose a user in an eligible Claude Enterprise organization changes the cost code on a local Cowork session, and the Compliance API still shows the old value. That is expected until the session sends another Claude API call, since the reported labels come from the latest retained call. Searching the Activity Feed won't help, as local session tag changes aren't recorded there. Polling with overlapping `updated_at.gte` windows is how an integration picks up the new value, which appears in the session's `tags` object.